Setting `temperature`, `top_p` or `top_k` to something other than its default gets a Claude API request rejected on four models: Claude Haiku 5.5, Claude Sonnet 5, Claude Sonnet 5.5 and Claude Sonnet 5.6. On API version `2023-06-01` their rule concerns the value. It is narrower than the rule for Claude Opus 4.7 and later Opus models, which answer with a 400 whenever one of the parameters appears, the default value included.